Dan builds internal tooling and suspects that his Claude Code sessions lose their prompt cache when the set of tools sent with a request shifts. He has been jotting tool counts in a notes file to test the idea.

The status line, the scriptable bar at the bottom of Claude Code, can report those numbers. In Claude Code v2.1.260 or later, the `prompt_cache.last_miss_cause` object names the likely cause of the most recent cache miss. When its `causes` array includes `tools_changed`, the object gains two counts: `tools_added`, how many tools were added to the request, and `tools_removed`, how many were removed from it. They accompany only that cause, so Dan's Bash script uses fallbacks:

```bash
input=$(cat)
ADDED=$(echo "$input" | jq -r '.prompt_cache.last_miss_cause.tools_added // 0')
REMOVED=$(echo "$input" | jq -r '.prompt_cache.last_miss_cause.tools_removed // 0')
echo "tools +$ADDED -$REMOVED"
```